Every month, Hana, a team lead, glances at her past token and cost totals in Claude Code and rereads earlier reports on her sessions. A colleague suggests clearing "cache-looking" files from `~/.claude/`, and two of them back exactly those habits.

`~/.claude/stats-cache.json` holds the aggregated token and cost counts that the `/usage` command shows. Deleting it loses the historical totals displayed there.

`~/.claude/usage-data/` belongs to the `/insights` command. Deleting that directory loses past `/insights` reports, together with the cached analysis data used to build them.

Claude Code allows both paths to be removed by hand, so the choice is Hana's. If she wants her `/usage` history and earlier `/insights` reports to remain available, she should leave the file and the directory where they are.